**Replay: restarting a message thread**

Replay is the recovery step for message threads (beta, Claude Messages API). The client sends the full conversation, including its new messages, in a new create request with `system` and `tools`:

```json
"thread": {"type": "create"}
```

Three errors lead to it. For a 404 `thread_not_found`, replay is the fix. For `thread_continue_in_flight`, it is an alternative to letting the running request finish. For `thread_already_continued`, it applies when the client never received the response that continued that `id`.